# How to retry a Plugins API repository validation in Python

A nightly job that checks a plugin marketplace through the Plugins API (Claude Enterprise organizations only, with an Enterprise Admin API key holding `read:plugins` or `write:plugins`) needs to separate temporary trouble from real defects.

1. **Check `ref` first.** An empty `ref`, one over 255 characters, one containing `..`, or one with any character outside ASCII letters, digits, `.`, `_`, `-`, `+`, and `/` gets a `400`. Resending it unchanged is pointless.
2. **Retry on transient codes.** This Anthropic Python SDK loop stays below the limit of 10 validations a minute. Set the client timeout well over 120 seconds.

```python
import time
import anthropic

TRANSIENT = {
    "marketplace_host_rate_limited",
    "marketplace_host_server_error",
    "marketplace_host_timeout",
    "marketplace_host_unreachable",
    "marketplace_repo_access_denied",
    "marketplace_sync_transient_fetch_budget_exhausted",
    "marketplace_validate_network_error",
    "marketplace_validate_deadline_exceeded",  # usually transient
}

client = anthropic.Anthropic()

for attempt in range(3):
    report = client.organization.plugin_marketplaces.validate_repository(
        repository_url="https://github.com/example-org/claude-plugins",
        ref="release-candidate",
    )
    if report.manifest_error_code not in TRANSIENT:
        break
    time.sleep(60)
```

3. **Expect a misspelled branch in the report.** A well-formed `ref` naming a branch that the repository lacks produces a successful response with `valid: false`, and `manifest_error` explains that the branch was not found.
4. **Let position explain unfamiliar codes.** More codes might be added. An unknown value in `manifest_error_code` means the content could not be validated, one on a `plugin_errors` entry means that plugin would be skipped, and one on a warning means validation saw no reason to skip it.
5. **Treat `valid: true` as partial evidence.** Validation runs only the content checks that open a synchronization and performs no content scan, so an error-free plugin can still fail or be skipped. Files that the scan cannot check, for instance, raise no validation error.